Given a choice between a few test cases graded carefully by people and many test cases graded automatically, the larger automated collection is the better option, even though the human grading is of high quality. That preference for quantity with automated grading was the July 2024 recommendation for building an eval set, the group of test cases that measures a Claude application's performance.